**Q: If I use the element lists in the claude-for-legal claim-chart skill, can I treat them as the law for my case?**

No. The claim-chart skill, part of the Litigation Counsel plugin (`litigation-legal`) in Anthropic's claude-for-legal GitHub repository, includes a reference file named `element-templates.md`. It holds baseline element lists for common civil causes of action and affirmative defenses, and it says of them: "These are a baseline, not the controlling law." What controls is the statement of elements in your jurisdiction, found in the governing statute or the pattern jury instruction. That could be CACI in California, NYPJI in New York, the federal circuit's pattern charge, or a state-specific pattern. Those elements must always be confirmed before mapping begins.